The business snapshot returned by `get_business_snapshot` does not carry margin, stock or campaign figures, according to the `performance-insights` skill for the merchant agent in Anthropic's anthropics/commerce-agents repository. The skill directs the agent to other tools for them. Margin and stock come from `get_pricing_context` and `get_listing`, while campaign spend and revenue come from `get_campaign_performance`.